**Troubleshooting table in the zoom-meeting-sdk-web skill**

The zoom-meeting-sdk-web skill, in the partner-built Zoom plugin for Claude, includes a troubleshooting table for the Zoom Meeting SDK for Web. When a join fails with a signature error, it says to verify signature generation and check the sdkKey format. For missing HD video, it says to enable the SharedArrayBuffer headers and check browser support. If callbacks are not firing, it says to ensure `inMeetingServiceListener` is called after init succeeds. The skill gives these two HTTP headers for enabling SharedArrayBuffer:

```
Cross-Origin-Opener-Policy: same-origin
Cross-Origin-Embedder-Policy: require-corp
```